**I'm contributing to the Anthropic Ruby SDK. If a caller builds a request that looks wrong, should my helper catch it or tidy it up before sending?**

Neither. The "Common mistakes" list in CLAUDE.md, the contributor guide in anthropics/anthropic-sdk-ruby, tells contributors not to validate, hoist, merge, reorder or drop parts of a request the caller built. Input is transformed only as far as the API spec specifies, and everything else goes through verbatim. If the request is bad, the API is left to answer with an actionable 400. The guide also points out that `extra_body`, `extra_headers` and `extra_query` exist so power users can always send what they need.